Marcus, a tenant administrator for a public health agency, gave the laboratory organization its share of purchased access last week. An analyst there now emails him directly, asking to be given a particular level of access by name.

In Claude for government, the work is split between two roles. Marcus, as tenant administrator, divides a billing account's pool of seats among organizations on the **Seats** page in the tenant admin portal. A seat entitles one person to use Claude and belongs to a seat tier. Once the laboratory holds its seats, the **organization's owners** assign seat tiers to users. They can do it individually, which suits this one analyst, or by directory group, which suits a whole team at once. Marcus should forward the request to the laboratory's owners.